Seven companies with cybersecurity offerings on Claude Opus were arranged under three headings by Anthropic on May 21, 2026. PwC represented the deployment of governed AI into production. Accenture, TrendAI and Deloitte worked on narrowing the gap between finding a vulnerability and fixing it. Wiz, Palo Alto Networks and CrowdStrike handled offensive testing at scale. The grouping comes from the article titled "How our partners are putting Opus to work for cybersecurity".